**Stop Work**

Stop Work is the Claude API beta Environments endpoint that stops a work item by initiating either a graceful or a forced shutdown:

```
POST /v1/environments/{environment_id}/work/{work_id}/stop
```

Its request object, `BetaSelfHostedWorkStopRequest`, has one optional boolean field, `force`, whose default is false. Setting `force` to true stops the work immediately, without graceful shutdown:

```json
{"force": true}
```